Marisol runs a two-van moving company and has never had a website. She already uses Claude, and she wonders whether she could set up a site and keep it going from there.

The Claude marketplace lists a plugin made for this purpose, called Business Websites by Sitelas. Its listing opens with the line "Build and run your business website from Claude," which covers both halves of what Marisol wants: creating the site in the first place and operating it afterward. Movers are among the local businesses that the listing names. To look into it, Marisol can open the plugin's page at claude.com/marketplace/plugins/business-websites-by-sitelas and compare the description with what her company needs.